**Q: Can Claude on Amazon Bedrock actually read PDFs, or is it limited to text and pictures?**

Yes, it reads PDFs. Claude on Amazon Bedrock can read and analyze a PDF document just as easily as it handles an image. You include the file in a user message, add an instruction, and Claude responds based on what the document contains.

That capability supports three broad kinds of workflow. Document analysis is one, where Claude examines what a file contains. Summarization is another, such as asking for a one-sentence overview of an article. The third is question answering, where you send a PDF and ask about its content. If you already send images to Claude through Bedrock, the process for PDFs is similar, with some differences in how the document is specified in the message.